**Q: How does a fold check-in end in single-agent-loop-kit, and where is the decision recorded?**

In Anthropic's single-agent-loop-kit, the check-in that follows folding a subagent into the main agent closes with one question under its Need heading: "Keep it and go on to <next item>? keep and go on / keep and stop / fix / revert". The placeholder `<next item>` stands for the next item on the worklist. The person decides among those four options. After that, the item is ticked in `PLAN.md`, together with the numbers from the run and the person's decision.